**Q: I came across "SearchAtlas Toolkit" on the Claude marketplace. What is it, and what kind of work does it cover?**

The SearchAtlas Toolkit is a plugin listed on the Claude marketplace, and its listing describes it as the official SearchAtlas command-line toolkit. It provides workflows in five areas: SEO (search engine optimization), Google Business Profile (GBP), PPC (pay-per-click advertising), content and AI visibility. These workflows are powered by the SearchAtlas MCP, meaning SearchAtlas's Model Context Protocol server. The plugin's parts include a connector, a skill named using-searchatlas, slash commands such as /business-report and /onboard-client, and a hook that runs at session start.